**Non-interactive Claude Code runs under a Claude apps gateway policy**

A non-interactive run is one such as `claude -p`, an Agent SDK session, or a session in Claude Desktop's Code tab. These runs can't display the security approval dialog that Claude Code normally shows before applying certain settings pushed by a Claude apps gateway managed policy. The run uses the pushed settings for its own duration only, and nothing is recorded as approved. The developer therefore still gets the dialog in their next interactive session.